**The Deploy on AWS Plugin: Structure and Components**

Deploy on AWS is a plugin listed in the Claude plugin marketplace. It deploys applications to Amazon Web Services (AWS) and supplies architecture recommendations, cost estimates and Infrastructure as Code deployment along the way. Infrastructure as Code, abbreviated IaC, means describing cloud resources in files that a tool can apply, rather than creating them by hand.

According to its marketplace listing, the plugin organizes the work as a guided workflow of five stages, all of which take place inside the user's editor:

1. It analyzes the codebase.
2. It recommends AWS services.
3. It estimates the monthly cost.
4. It generates Infrastructure as Code, using CDK or CloudFormation.
5. It executes the deployment.

Three MCP servers power this workflow. An MCP (Model Context Protocol) server is a program that exposes tools or data to an AI model. The server named `awsknowledge` handles architecture validation and provides AWS documentation. Real-time cost calculations come from `awspricing`. The third server, `awsiac`, supplies best practices for infrastructure as code.

Deployment is not the only output. The plugin can also generate validated AWS architecture diagrams, and it delivers them as draw.io XML. A developer who uses Deploy on AWS can therefore obtain service recommendations, a monthly estimate, IaC files, a diagram and a deployed application from the same plugin.